`enabled: false` turns off `web_search` or `web_fetch` in Claude Managed Agents, and it is the recommended setting unless the job needs the web. For a job that does need it under `limited` networking, list the sites in two places: the environment's `allowed_hosts` and the tool's `allowed_domains`. Alternatively, the tool's `blocked_domains` can be set to shut some sites out.